**`client.beta.memoryStores.memoryVersions.redact`**

`redact` is the beta method in the Anthropic TypeScript SDK that redacts a memory version in a memory store. It takes the `memoryVersionID` and an object of request parameters, sends POST /v1/memory_stores/{memory_store_id}/memory_versions/{memory_version_id}/redact, and returns a `BetaManagedAgentsMemoryVersion`. It is one of just three methods on the `memoryVersions` resource, next to `retrieve` and `list`. That resource has no create, update or delete method. The example uses `client` for the SDK client and `params` for the parameters.

```ts
client.beta.memoryStores.memoryVersions.redact(memoryVersionID, { ...params });
// -> BetaManagedAgentsMemoryVersion
```